**Q: I'm new to this. I listed our spend limit increase requests with the Claude API and got exactly 20 back, though I know we have more. How do I get a bigger batch?**

Twenty is the default page size. The endpoint `GET /v1/organizations/spend_limit_increase_requests` accepts an optional numeric query parameter, `limit`, which is 20 when you don't set it. You can choose any value from a minimum of 1 to a maximum of 1000.

```bash
curl "https://api.anthropic.com/v1/organizations/spend_limit_increase_requests?limit=1000" \
    -H 'anthropic-version: 2026-10-21' \
    -H "Authorization: Bearer $ANTHROPIC_API_KEY"
```

If you have more requests than one response can hold, take the `next_page` value from the response and send it as the `page` parameter on your next call.